`basicdocs-digital-nomad-visa` is a component of the Basic Docs plugin on the Claude marketplace. It helps a remote worker with a digital nomad visa and takes the worker's income as its starting point. According to the plugin's listing, it covers the countries that income reaches, then one chosen country, then that country's documents and forms. Everything is given in the government's own words and in the order to do it. The plugin's help is not legal advice.